# Comparing Zoom MCP Errors by Where the Request Stops

Five errors described in the troubleshooting guide of the partner-built Zoom plugin for Claude arise at different points in a request's path.

| Error | Point of failure | Fix |
|---|---|---|
| `Access token is required` (`-32001`) | The plugin's bundled connector has no token, so no Authorization header reaches the Zoom MCP endpoint. | Set `ZOOM_MCP_ACCESS_TOKEN`, then restart Claude Code or re-enable the plugin. |
| `Can not found tool: ... in this MCP Server` (`-32602`) | The active MCP server lacks the tool, or the request went to the wrong MCP surface. | Re-run `tools/list` and use current tool names. Send Zoom Docs requests to the dedicated Docs MCP server and Whiteboard requests to the plugin's whiteboard skill. |
| `Call handle error` (`-32603`) | The protocol layer accepted the call, but the server failed while handling it. | Re-check required parameters against the live `tools/list` schema and retry with the missing arguments. |
| `400 invalid param` | The tool reached the downstream Zoom API, which received an invalid argument. | Remove the argument or supply a valid value, then retry. |
| `401` on a direct download | A returned resource URL was fetched without the bearer token that it still requires. | Add `Authorization: Bearer YOUR_TOKEN`. |

The token for the first row is set like this:

```bash
export ZOOM_MCP_ACCESS_TOKEN="YOUR_ACCESS_TOKEN"
```

The two argument errors each have an observed case on record. `-32603` was seen when `recordings_list` was called without its required arguments, and `400 invalid param` was seen when `create_file_with_content` was given a bogus `parent_id`. In those cases the first called for adding arguments and the second for removing or replacing one.